A backend engineer's product already calls several language models, and her manager wants to trial one more. She worries that adding it means rebuilding the plumbing, so she looks for another company's experience.

Lokalise, a localization platform that runs multiple AI translation engines, added Claude 3.5 Sonnet to its existing tools. The Lokalise case study on claude.com says the integration was straightforward thanks to Anthropic's clear documentation and stable API performance. CMO Etgar Bonar put it this way: "Claude integrated seamlessly with our existing model infrastructure, requiring minimal adaptation and allowing us to rapidly deploy and iterate."

The smooth integration let Lokalise quickly stand up an A/B test framework, evaluate results across numerous language pairs and begin deployment without major backend rework.